**Beginner here, using the Python SDK. How do I switch off my agent's system prompt and use a different model for just one Managed Agents session, then check that it worked?**

Pass an overrides object as `agent`. In Claude Managed Agents (beta), `"system": None` clears the prompt for that session, and the `model` entry selects the replacement, here `claude-sonnet-5-6`:

```python
session = client.beta.sessions.create(
    agent={
        "type": "agent_with_overrides",
        "id": agent.id,
        "model": {"id": "claude-sonnet-5-6"},
        "system": None,
    },
    environment_id=environment.id,
)
print(session.agent.model.id)
print(session.agent.system)
```

The two printed values come from the resolved configuration, meaning the agent's settings with your overrides applied. Simply omitting `system` would inherit the prompt instead of removing it. The `model` override replaces the agent's entire `model` object, so its `effort` isn't carried over. On Amazon Bedrock, session samples like this one may need changes.